A `thinking_delta` handler can be written correctly and still print nothing. On Sonnet 5+, Opus 4.7+, Mythos 5/5.1/5.2 and Fable 5/5.1/5.2, the Claude API leaves streamed thinking text empty unless the request asks for summaries, because omitted is the default display mode on these models. The fix belongs in the request and not in the TypeScript event loop: put `display: "summarized"` in the `thinking` object.

```typescript
thinking: { type: "adaptive", display: "summarized" },
```